`GetMeetingEmojiReactionController()`, `GetMeetingPollingController()`, `GetMeetingWhiteboardController()`, `GetMeetingDocsController()` and `GetMeetingImmersiveController()` are getters on `IMeetingService` in the Zoom Meeting SDK. In that order, they lead to emoji reactions, polling, the whiteboard, docs and immersive view. The Zoom plugin's navigation guide in Anthropic's knowledge-work-plugins repository places all five among the Windows-only features of the SDK.